Tuning token spending on Claude Sonnet 5.6 or Claude Opus 5.6 follows a simple order: begin at the default, state it in the request anyway, and afterward compare the other levels on tasks of your own. With Claude Opus 5.6, the comparison points down to `low` if quality stays the same, and up to a higher level if the improvement justifies the extra cost. The default to state on both models is `medium`, passed in the Messages API through `output_config.effort`.